# Postmortem: a tolerated edit, a 400 and a retry loop in a Claude agent

**Background.** The agent replayed Claude's `thinking` blocks on each turn. Preserved thinking includes a prefix check, which verifies that the conversation before a replayed block has not changed. The agent rewrote earlier turns and never set `prefix_mismatch_behavior`, the field that selects how a prefix mismatch is handled.

**First stage: a record with no error.** Results showed `thinking_mismatch_allowed`, and the team read it as approval. With the field unset, it says only that the check was recorded, and a 400 can replace it on a later request.

**Second stage: 400s.** Requests began to be rejected. A request with the field unset might or might not get the 400, except on Claude Opus 5.6, Claude Sonnet 5.6, Claude Fable 5.2, Claude Mythos 5.2 and Claude Mythos 5.1, and the agent's model was not among those five. For the remaining models on Bedrock and Vertex, the 400 applies to accounts and projects that first used Claude there on or after August 31, 2026; earlier ones might or might not get it. The earlier successes had promised nothing about later requests, and the same would hold after a move to a new organization or cloud account.

**Third stage: the loop.** An error handler removed thinking from the retry and left the stored history alone. The following turn was rebuilt from storage, sent the refused blocks again and failed. That pattern repeats on every turn for the rest of a conversation.

**Actions.**
1. Make any strip deterministic and record it with the conversation.
2. Remove the history edits from the agent.
3. Set `prefix_mismatch_behavior` explicitly, since defaults vary by model and surface, and monitor the mismatch entries or the 400s.